While reviewing a pull request, Amara sees that a teammate's rule for admitting outside identities to Anthropic checks only who the incoming token is addressed to. She needs to know whether that is enough.

It is not. In the Anthropic Terraform provider (public beta), the `match` argument of `anthropic_federation_rule` holds the conditions that the verified JWT (JSON Web Token) must satisfy for the rule to apply. At least one of `subject_prefix`, `claims` or `condition` is required. Three shortcuts do not count: `audience` alone, a wildcard-only `subject_prefix` like `*`, and an `iss` entry in `claims` that equals the issuer's own `issuer_url`.

Amara can ask for a specific subject, which is checked against the token's `sub` claim:

```terraform
match = {
  subject_prefix = "repo:my-org/my-repo:ref:refs/heads/main"
}
```